**Schedule with an Admin or Billing member before you unlink**

Settle on a time with someone who holds the Admin or Billing role in the customer's Claude organization before you unlink that customer to get a new approval. The reason is a pause in billing: it begins with the unlink and lasts until your app successfully exchanges the new approval's code. This planning step precedes linking a customer again in Claude Platform OAuth (beta) Linked billing when the connection has a refresh token.